For months, a résumé-writing tool on Claude Opus 5 has patched users' first messages whenever a job title changed. With Claude Fable 5.1 coming, the developer worries that every patched thread will fail and plans to restart them all.

No client work is needed for the upgrade. Claude Fable 5.1 reads Claude Opus 5's thinking blocks (reasoning replayed with the history), and `input_transformations` comes back `[]`. Its prefix check, which tests that the conversation before a block is unchanged, has nothing to compare here: a Claude Opus 5 block carries no conversation record, so an edit made before it does not invalidate it.

The exposure begins afterwards. Only turns that Claude Fable 5.1 produces can break, so patching a message that precedes one of its blocks is the habit to stop; append the new title instead.